`reproducible` is the optional boolean parameter of `forward_bugs_to_engineering`, an example one-click action in the TypeScript email-agent demo from anthropics/claude-agent-sdk-demos. The action's handler function gives it a default of false while destructuring `params`. In the email sent to engineering, true is rendered as "Yes". Any falsy value is rendered as "Unknown", so even an explicit false never prints "No".

```typescript
const { emailId, priority, affectedFeature, reproducible = false } = params;

// inside the forwarded email's template literal:
// **Reproducible:** ${reproducible ? "Yes" : "Unknown"}
```